Hannah is a QA tester whose staging site sits behind a sign-in page. She is already logged in through Chrome and wonders whether Claude would get stuck at the login screen if she asked it to test a page.

When Claude runs a browser task from the Claude Code VS Code extension, it shares her browser's login state. It can therefore access any site she is already signed into, which covers the staging site and also every other site where her Chrome session is signed in. Claude opens new tabs for these browser tasks.

To start, Hannah checks the Claude in Chrome prerequisites, confirms that she is signed into the staging site, and types `@browser` followed by her testing task in the prompt box at the bottom of the chat panel.